**Q: Could someone show me a complete curl command that turns Claude Tag on for a Slack workspace and tells it to be brief?**

Call the Claude API's beta Update Slack Workspace endpoint. Set `$ID` to the workspace's identifier, which starts with `slws_`, and `$ANTHROPIC_API_KEY` to your API key:

```bash
curl https://api.anthropic.com/v1/organizations/claude_tag/slack_workspaces/$ID \
    -H 'Content-Type: application/json' \
    -H 'anthropic-version: 2026-10-21' \
    -H 'anthropic-beta: experimental-claude-tag-2026-10-21' \
    -H "Authorization: Bearer $ANTHROPIC_API_KEY" \
    -d '{
          "settings": {
            "enabled": true,
            "instructions": "Keep replies short."
          }
        }'
```

This POST request sets `enabled` to true and `instructions` to "Keep replies short." Because the update is partial, the workspace's other Claude Tag settings stay unchanged. If either value is refused, neither is stored. A 200 response contains the workspace as a `BetaClaudeTagSlackWorkspace` object.